# Where did the file go? A location guide for Claude Code attachments and images

The place Claude Code stores an attachment, image or download depends on how it entered the session. In this guide, `cleanupPeriodDays` is the setting for how long session data is kept, 30 days by default.

**You attached it from the web or mobile app.** Ask which kind of session you were messaging.

- For a Remote Control session, the file is on your machine in `~/.claude/uploads/<session>/` until `cleanupPeriodDays` passes. Photos attached from the mobile app land there as well.
- For a cloud session, nothing is saved on your machine. The attachment is in that session's own cloud environment.

**You pasted or attached an image in Claude Code.** The version decides.

- v2.1.274 and earlier saved attached images in `~/.claude/image-cache/<session>/`. The cleanup sweep removes leftover directories of other sessions there without waiting for the cutoff.
- Later versions save pasted and attached images in a per-session `images/` directory under the temp directory that the `CLAUDE_CODE_TMPDIR` variable controls.

**An MCP tool returned the image.** The full-size copy is in `~/.claude/projects/<project>/<session>/tool-results/`. That folder also takes large tool outputs spilled to separate files and any message of yours too long to send in full.

**An MCP task produced a result Claude hasn't read.** It waits in `mcp-tasks/` in the same session folder, along with what a resumed session needs to follow its running tasks again.

**Claude saved it from a connector.** Look in `~/.claude/projects/<project>.<hash>/connector-downloads/`.

The `tool-results/`, `mcp-tasks/` and `connector-downloads/` contents are all deleted after `cleanupPeriodDays`.